Personal memories and, on Pro, Max, or Ultra plans, the list of allowed websites can be added to Claude only while you're signed in to the account and organization where you used them. If you upload projects that belonged to a different account or organization, those memories and websites stay out, and so do any skills you published. Keep this in mind when moving work from the standalone Claude Science app into Claude.